Basic science and R&D are among the areas that the program's launch post lists for the Standard Use grant, and this is one basis for expecting computational protein binder design to sit at that access level. It is an expectation only, since the declared and approved use case of each organisation determines what is in scope, and the program contact is the person to ask about an uncertain filing category. The expectation and the caution both come from Binder Gauntlet, a guide in Anthropic's anthropics/life-sciences repository.